A Model Context Protocol client may want only the entries directly under one URI, in the way `readdir` works on a directory, or it may want to walk an entire subtree. Those two forms of hierarchy-aware, URI-scoped listing are planned subjects of investigation in the Filesystems Working Group charter, under the heading of scoped listing and directory traversal. The group also plans to work out how they fit with the listing operation MCP has today, the flat `resources/list`.